Developers at a medical device maker use Claude Code through Claude Enterprise with zero data retention (ZDR), and they keep asking their administrator, Ken, for Claude Fable 5. It is a Covered Model requiring 30-day data retention, so ZDR stands in the way. Ken's choice depends on whether protected health information (PHI) is involved. For work without PHI, he can ask the Anthropic account team to change the retention setting or to set up a separate sandbox organization, or the developers can access Claude Code through a first-party (1P) API organization with standard retention. Those options fall outside Anthropic's Business Associate Agreement (BAA) and must not receive PHI. To keep the work under the BAA, he instead replaces ZDR with the HIPAA configuration applied to Claude Code (local mode) and Cowork (local mode) on a HIPAA-ready Enterprise plan.